`thinking: {type: "between_tools"}` is the Claude API setting for running Claude Sonnet 5.5 with thinking off. It applies at effort `high` or below.

```json
"thinking": {"type": "between_tools"}
```

The setting does not carry forward to the next Sonnet. Claude Sonnet 5.6 answers `between_tools` with a 400 error, since thinking on that model can't be turned off.